# Starting over: when a conversation needs a second message thread

A conversation and a message thread are different things. The conversation belongs to the application. The thread (a beta feature of the Claude Messages API) is a short-lived server copy tied to particular settings, and one conversation may pass through several threads.

Whether a change forces a new thread depends on the field. Per-turn fields, among them `max_tokens`, `stop_sequences`, `stream`, `metadata` and `service_tier`, vary freely (`fallbacks` is its own edge case). Fixed fields, such as `model`, `thinking` and `tool_choice`, hold one value throughout. The create-only fields, `system` and `tools`, appear on the first request alone. Changing a field from either of the last two groups means a new create request with the full conversation and the new value.

Take an agent that needs different `skills` in its `container`. The skills are fixed, so the application opens a new thread. It goes on sending `container` with each request that uses it, because the API never stores the container `id`. A different model or a different set of `anthropic-beta` values takes the same path.

New `system` or `tools` values bring an extra hazard on these models:

- Claude Fable 5.2 and Claude Fable 5.1
- Claude Mythos 5.2 and Claude Mythos 5.1
- Claude Opus 5.6 and Claude Opus 5.5
- Claude Sonnet 5.6 and Claude Sonnet 5.5
- Claude Haiku 5.5

There, the change invalidates the `thinking` and `redacted_thinking` blocks already in the history, and the create request can fail with a 400. Sending the conversation with every such block left out prevents the failure. The trade-off is that the model replies without access to that earlier reasoning.